Tool search together with `defer_loading` lets a Claude API application load tools on demand while prompt caching stays intact. Tools marked with `defer_loading` are excluded from the system-prompt prefix. Once the model finds one through tool search, its definition is appended inline to the conversation history as a `tool_reference` block, and the prefix is untouched. Begin with a small, cached set of always-loaded tools, defer the rest, and the same cache hit carries across every turn.